**Three ways to save in Claude Code, compared**

Anthropic's on-demand webinar "Maximizing Value from Claude Code" traces where a session's tokens go. It looks at what sets the price of a token, at what determines the number of tokens sent, and at the few habits and settings that make one session efficient and another wasteful. Three of its topics show how differently these savings work.

| Topic | The waste it targets | What the webinar advises |
|---|---|---|
| Prompt caching | History that loses its cached price | Change the model, effort or fast mode only at the right moments |
| Lean context | Noisy commands and high-output jobs | Quiet the commands and give the jobs to subagents |
| Startup context | Unused material added to every turn | Run `/context` and cut what doesn't belong |

Prompt caching is about what the session's history costs. While the cache holds, that history is charged below the ordinary input price, and the webinar names three changes that break it: the model, the effort level and fast mode.

Lean context is about what enters the session as work proceeds. When a subagent takes on a job with heavy output, the session receives only the answer.

Startup context is about what is already present at the start. The `/context` command shows what CLAUDE.md and MCP servers contribute to every turn. The webinar presents the trimming as a ten-minute cleanup whose benefit returns in each later session.